**Q: Is every problem with the request body or an attached document a 400 when counting tokens?**

One of them is a 413. On the Claude API's beta `POST /v1/messages/count_tokens` endpoint, `request_body_too_large_after_decoding` is returned with HTTP status 413. These request-body and media error codes use HTTP status 400:

- `request_body_encoding_invalid`
- `request_body_encoding_unsupported`
- `request_json_values_limit_exceeded`
- `document_text_limit_exceeded`
- `media_processing_failed`

Each of these strings is the value of `error.details.error_code` in the response body, which lets your code tell apart failures that share a status. The endpoint counts tokens in a Message including tools, images and documents, and it can return the Claude API's general HTTP errors as well.